A graduate student has cloned Anthropic's claude-cookbooks repository to measure summary quality for her thesis. She is about to run a setup step to create a configuration file for the testing tool, and she pauses to check whether the project needs it. For the summarization evaluation, which uses the Promptfoo evaluation tool, it does not. This command can be skipped:

```
npx promptfoo@latest init
```

The reason is that the `evaluation` directory of `capabilities/summarization` already contains an initialized `promptfooconfig.yaml` file. Once her prerequisites and API key are set, she can move into that directory and pass the existing file straight to the evaluation command:

```
npx promptfoo@latest eval -c promptfooconfig.yaml --output ../data/results.csv
```